**My app needs Postgres, a Redis instance and somewhere to store uploaded files. I think Railway can host all of that next to the app itself, but can someone confirm?**

That's correct, going by what Railway lists in the Claude Marketplace. Railway says it runs the full stack: Postgres, MySQL, Redis and MongoDB are available, along with volumes and S3-compatible buckets. All of these sit alongside your services on private networking. For your case, Postgres and Redis are both on the list, and volumes and S3-compatible buckets are the storage options Railway names.